Two agents handle quotes at a moving company. The estimate agent talks to customers, and its definition names a second, smaller agent for packing materials. Only the packing agent uses the Claude model that is about to be retired, so the developer expects to make one edit.

Claude Managed Agents (beta) needs two, in a fixed order. First, update the listed agent, here the packing agent, to the new model. That update produces a new version of it. Second, update the estimate agent so that its list references the new version, which exists only after the first step.

Stopping halfway leaves the problem in place, because an agent that lists another agent keeps the old version of it. After the retirement date, creating a session with the estimate agent would return a 400 error, even though the estimate agent's own model is still supported.